`/scaffold-commerce-agent` creates a new commerce agent from nothing. Its first step is asking about your stack, and its second is playing the plan back to you. Then it scaffolds on the reference packages of Claude for commerce, the open-source blueprint for commerce agents on Claude. The result can be a shopping agent that customers use inside your app, a merchant agent for the people running the store, or both. The command is part of the blueprint's Claude Code plugin.